**`CLAUDE_CODE_DISABLE_AGENT_PROGRESS_SUMMARIES`**

`CLAUDE_CODE_DISABLE_AGENT_PROGRESS_SUMMARIES` is a Claude Code variable that switches off progress summaries for subagents. Setting it to `1` stops both the summaries and the requests that write them:

```bash
CLAUDE_CODE_DISABLE_AGENT_PROGRESS_SUMMARIES=1
```

The changelog entry for it appears under version 2.1.323, which notes that the variable has been available since 2.1.318 and references anthropics/claude-code#86879.